Devon owns a Claude for government organization for a county permitting office. A colleague in another department tells him to check funding under a tab in the organization admin portal, but his navigation doesn't list it. He reloads the portal twice and wonders whether something is broken.

The tab his colleague means is **Billing**, and it appears in the navigation only when two conditions hold. The billing account, which is the funding pool that pays for one or more organizations in the tenant, must be active. Devon's own organization must also be active on that account. An active account is not enough if the permitting office isn't active on it. Because tenant administrators arrange funding with Anthropic, they are the people for Devon to contact about credits or spend caps.